# Teacher-facing and student-facing content in social studies differentiation

For a social studies lesson, the `k12-lesson-differentiation` skill in the anthropics/k12-teacher-skills repository writes for two audiences. The teacher receives a differentiation plan, and students receive a worksheet for their tier: Below (Group A), At (Group B) or Above (Group C). The skill's social studies mapping for the file `differentiation.json` treats the two audiences differently in some places and keeps single values in others.

| | Teacher side | Student side |
|---|---|---|
| Document | Differentiation plan | Worksheet |
| Maximum length | 3 pages | 2 pages each |
| Facet of each task key | `teacher` | `student` |
| What the facet holds | The difficulty and what to watch for, as a plain sentence | The task itself |

**Where content splits.** The split happens inside the task keys. Keys `shared.t1` to `shared.tN` contain the source analysis tasks common to all tiers, with one task in each key. Every key is faceted, meaning that it carries two values: a plain sentence for the teacher about the difficulty and what to watch for, and the task for the student. The worksheet template separately forbids teacher notes, look-fors and rationale on any worksheet.

**Where content stays single.** The mapping gives the identifying fields no facets. The value of `shared.subject` is `"Social Studies"`. The pair `shared.standard_code` and `shared.standard_text` records the standard, which may be a state standard or one from the C3 Framework, and it must be entered verbatim.

**Where the limits differ.** The plan's ceiling of 3 pages is one page higher than the 2-page ceiling on each worksheet.